# How to renew the chart-created environment key in self-hosted Claude Managed Agents

These steps apply to self-hosted Claude Managed Agents installed on Kubernetes with the Helm charts from the release archive. They cover the environment key that the charts themselves created. The dispatcher, which polls the server for work and starts a sandbox pod for each session, reads this key.

**1. Find the expiry date.** Describe the Secret `cma-environment` in the `cma` namespace:

```bash
kubectl -n cma describe secret cma-environment
```

**2. Wait for the renewal window.** The server chart's `helm upgrade` writes a new key into the Secret only if the current key expires within 60 days. An upgrade earlier than that does not renew it. Because nothing else renews this key, you need at least one run inside those last 60 days.

**3. Upgrade the server chart.** Change to the top directory of the archive for the release that is installed, and run:

```bash
helm upgrade cma-server kubernetes/server/chart --namespace cma-server -f cma-server-values.yaml --wait
```

**4. Restart the dispatcher.** The restart is what makes the dispatcher read the new key:

```bash
kubectl -n cma rollout restart deployment/cma-dispatcher
```

The server's log gives a late reminder if you let the first half of the window pass. Through the last 30 days of an environment key, the server logs a warning for each request made with that key, starting with `environment key is within 30 days of expiry`. If the warning concerns the chart-created key, the key is already inside the 60-day window, so steps 3 and 4 can run right away.